**Both new 5.2 models work with Dreams now, don't they? I remember Fable and Mythos being announced together.**

They were announced together, but the Dreams update named only one of them. On November 9, 2026, the day that Claude Fable 5.2 (`claude-fable-5-2`) and Claude Mythos 5.2 (`claude-mythos-5-2`) launched, Claude Fable 5.2 joined the models that Dreams supported. That announcement did not mention Claude Mythos 5.2 for Dreams, so check the Dreams supported models list before planning on it.

Dreams was in research preview on that date. Claude Fable 5.2 also came with its own condition: it required 30-day data retention and wasn't available under zero data retention unless Anthropic expressly authorized it.